The header of the options table, which lists the levers examined in a measured latency search on a Claude API workload, has five columns:

`Option | What it moves | Status | Result: seconds, quality, cost | Note`

Each row describes one lever, meaning one candidate change that was looked at while many changes were being weighed on an eval. Status is a closed set with four permitted values: kept, dropped, can't tell and not tried.